The `anthropic_beta_claude_tag_slack_workspace` resource manages the Claude Tag settings of a Slack workspace through Terraform (beta API, Claude Enterprise organizations only). Its `id` argument takes the workspace's Claude Tag ID, which begins with `slws_`. It doesn't connect a workspace, and no other resource does either; you can connect one in claude.ai. Don't confuse it with `anthropic_workspace`, an unrelated resource that manages a Claude Platform workspace.